**Q: Can someone show me what a deliberately basic starting prompt for Claude looks like?**

Claude Academy's course Claude with Google Cloud's Vertex AI has a worked prompt engineering example. Its goal is a prompt that generates a one-day meal plan for an athlete based on physical characteristics and requirements. The first attempt is one question followed by one line per input:

```
What should this person eat?

- Height: {prompt_inputs["height"]}
- Weight: {prompt_inputs["weight"]}
- Goal: {prompt_inputs["goal"]}
- Dietary restrictions: {prompt_inputs["restrictions"]}
```

The placeholders stand for the athlete's values, such as 180cm, 75kg, "maintain weight and improve power" and lactose intolerance. This version is intentionally basic and likely to produce poor results, which makes it a clear baseline to improve from.